**Four terms from the Claude Files API, defined (Python SDK)**

The Files API stores a file so that Claude Messages API requests can refer to it by ID. These terms apply to Python code that calls `client.files` with no beta header, which needs `anthropic` SDK 0.124.0 or later.

**Upload result.** `client.files.upload()` returns an object that describes the stored file. Its `id` is the value that later requests pass as `file_id`, its `size_bytes` is the size of the file in bytes, and its `expires_at` is the time at which the file expires, or `None` when the upload set no expiry.

**`expires_in_seconds`.** This upload parameter gives a file a limited life. It takes a whole number no smaller than 3,600 (1 hour) and no larger than 7,776,000 (90 days). The count starts at the upload, and the value can't be changed later.

**`files-api-2025-04-14`.** This is the header from the period when the Files API was in beta. Sending it alters what comes back: such requests receive `expires_at` only when the file has an expiry. Without the header, a file that never expires reports `expires_at` as `None`.

**File-sourced document block.** A message is made of content blocks, and a block of type `document` presents a PDF or text document to Claude. When the document is already stored, the block's `source` has type `file` and carries the ID:

```python
{
    "type": "document",
    "source": {"type": "file", "file_id": uploaded.id},
    "title": "Q4 Report",
    "citations": {"enabled": True}
}
```

Here `uploaded` is the upload result defined above. Both `title` and `citations` are optional, and `"citations": {"enabled": True}` turns citations on.